A freelance developer had been asked to add video meetings to a tutoring company's booking site. She found the partner-built Zoom plugin in the GitHub repository anthropics/knowledge-work-plugins, a Claude plugin for planning, building and debugging Zoom integrations, and wanted to know how its files were laid out before installing it.

The plugin's changelog answers this under its "Unreleased" heading: the repository was aligned with the current Claude plugin structure, built around three locations.

```
.claude-plugin/plugin.json
skills/
.mcp.json
```

The README explains the role of each one. `.claude-plugin/plugin.json` is the plugin manifest, `skills/` holds the slash workflows such as `/start` and `/debug-zoom`, and `.mcp.json` defines the bundled Zoom MCP connectors. To use the plugin, she installs the `partner-built/zoom-plugin` directory as a local Claude plugin. The changelog lists this alignment as unreleased, without a version number.